**Q: I'm writing the code that reads output from a Claude API batch job. I believe the results arrive as a streamed JSONL file. Is that correct, and where do I fetch it?**

That is correct. The beta Message Batches API streams the results of a Message Batch, a batch of Message creation requests, as a `.jsonl` file. The endpoint adds `/results` to the path of the batch:

```
GET /v1/messages/batches/{message_batch_id}/results
```

Your reading code should therefore expect the `.jsonl` format. Keep this endpoint apart from `GET /v1/messages/batches/{message_batch_id}`, without the `/results` suffix, which retrieves the batch itself and can be used to poll for its completion.